**Q: Any way to see which fields Claude Code dropped from my hook's JSON?**

Yes, the debug log shows them. Start Claude Code with the debug flag:

```bash
claude --debug
```

Then search the log for this message to see the fields that were ignored:

```text
Hook JSON output had unrecognized keys
```

This check is useful because Claude Code reports no error for misplaced fields: the JSON parses, and the fields are simply skipped. Typical cases are `permissionDecision` or `additionalContext` returned at the top level. Both of them need to be placed inside `hookSpecificOutput` to take effect.